A teacher named Noor has taken up jogging and keeps sending screenshots of her workouts to Claude, unsure how else to share them. If she is in the US on a Pro, Max or Ultra plan, the beta health features in the Claude iOS app can read her Apple Health data instead, and a question is all it takes to start.

She asks, "How have my runs been trending this month?" Claude requests access to her health data if it hasn't already been granted. Noor reviews the permission prompt and selects the option she prefers. Claude then analyzes the data and provides insights, often with charts that show the trends.

Should a number worry her, Claude is the wrong place for a diagnosis. It is not a medical device and cannot provide medical guidance, so she should always consult a licensed professional.